**Q: We're setting up Claude for Manufacturing, and the onboarding output is long. Can't it just save the gaps list to a file and skip printing it?**

No. The `onboarding` skill of the Claude for Manufacturing plugin, in Anthropic's GitHub repository anthropics/claude-plugins-official, tells Claude to print every document it produces in the reply, in full. Saving a copy as well is allowed, as Word or Excel and never as `.txt`, but a file cannot replace the reply. The skill's reasoning is that the person reads the reply, and every delimited block and outbound check lives there, so "a document only on disk has been neither seen nor checked." You can have a spreadsheet copy of the gaps list, but it comes alongside the printed version.